Making a Model Context Protocol (MCP) prompt accept input is a matter of giving its server-side function parameters, because each parameter becomes available as a variable to interpolate into the prompt. The values arrive from the client. In Python, the client collects them in a string-to-string mapping and sends it with the prompt name: this is the arguments dictionary, `args: dict[str, str]`, of `get_prompt`.

```python
result = await self.session().get_prompt(prompt_name, args)
```